Grammar compilation is the step in which the Claude API turns a structured outputs JSON schema into a grammar. On Claude Mythos Preview and every model with a version number of 5.5 or lower, such as Claude Haiku 5.5 and Claude Fable 5.2, the API compiles each schema and caches the resulting grammar. The first request that uses a specific schema has additional latency while compilation runs.